A release agent built on Claude Managed Agents publishes packages with a command-line tool that reads its access token from the shell environment. So far the developer has pasted the token into the agent's instructions and asked it to export the value before each run.

Vaults in Claude Managed Agents, which hold credentials for agents, have a credential type made for this. Environment variable credentials, supported since June 9, 2026, securely inject secrets into the agent's sandbox. They serve CLIs, SDKs and other services that authenticate through environment variables.

The developer stores the publishing token in a vault as an environment variable credential and deletes it from the instructions. A setting added June 30, 2026, `injection_location`, controls whether the credential's value is substituted, at egress, into the agent's outbound request headers, the request body, or both.